**What `output_tokens_details.thinking_tokens` covers**

`output_tokens_details.thinking_tokens` belongs to `Usage`, the token statistics type of the Claude Agent SDK for TypeScript, and requires TypeScript SDK v0.3.228 or later. The count covers the raw reasoning that the model produced. That raw text can run longer than the thinking text returned in the response body. Since the API obtains the number by re-tokenizing the raw text, it may be a few tokens away from the model's exact generation count.

```typescript
function rawReasoningTokens(usage: Usage): number | undefined {
  return usage.output_tokens_details?.thinking_tokens;
}
```